**Our organization has a short session length, so Claude Code on a remote server gets signed out on that same schedule, right?**

Only partly. With a Claude account, Claude Desktop can sign Claude Code in on a remote machine for up to 30 days, or for your organization's session length if that is shorter. That sign-in does follow your limit.

A Desktop SSH session, which runs Claude Code on the remote machine, can also run on a second sign-in: the separate one that belongs to Desktop's Code tab. The Code tab sign-in lasts up to 30 days whatever your organization's session length is. A short session length therefore doesn't guarantee a short sign-in for SSH sessions, and you should plan for each sign-in to last as long as 30 days.